# Comparing the Zoom User Events

Among the Zoom WebSocket events documented in the Zoom plugin, a partner-built Claude plugin in Anthropic's knowledge-work-plugins repository, five concern the users of a Zoom account. They differ in what triggers them and in what their example payloads contain.

| Event | Triggered when | Example `payload.object` fields |
|---|---|---|
| `user.created` | a new user is added to the account | `id`, `first_name`, `last_name`, `email`, `type`, `created_at` |
| `user.updated` | user details are changed | `id`, `first_name`, `last_name` |
| `user.deleted` | a user is removed from the account | `id`, `email` |
| `user.deactivated` | a user is deactivated | no example given |
| `user.activated` | a user is activated | no example given |

The creation example is the fullest of the three, with six fields describing the new person. The deletion example is the leanest, identifying the removed user by `id` and `email` only.

The update example stands apart because its payload has a second object. Next to `payload.object`, which holds the current values, sits `payload.old_object`, which holds the previous value of the field that changed. In the plugin's sample, a surname changes from "Smith" to "Smith-Jones":

```json
{
  "event": "user.updated",
  "payload": {
    "account_id": "abcD3ojkdbjfg",
    "object": {
      "id": "user789",
      "first_name": "Jane",
      "last_name": "Smith-Jones"
    },
    "old_object": {
      "last_name": "Smith"
    }
  }
}
```

Here `old_object` contains `last_name` alone, so reading both objects shows the value before and after the change.